Steering Claude away from bash commands and toward its own tools was the aim of two Claude Code releases from Anthropic. The first step favoured the file operation tools Read, Edit and Write over cat, sed and awk, and shipped in 2.1.21. The second cut unnecessary bash usage through clearer system prompts that point the model to Read, Edit, Glob and Grep in place of `cat`, `sed`, `grep` and `find`; it shipped in 2.1.31.